Token charges still apply when Claude's web search tool is used, and the per-search fee is an addition to them. Content generated by a search incurs standard token costs. The results are treated as input tokens in two situations: while Claude keeps searching inside the same turn, and in later turns of the conversation. On the Claude API the search fee itself is $10 USD per 1,000 searches, so the full cost of a search is that fee plus the tokens its results account for.